The reference custom tool loop is the Python starting point for a Claude Managed Agents client that real users depend on, if a call can need approval or take over 325 seconds. Under those conditions it is preferred to the simple streaming loop, a single pass over `client.beta.sessions.events.stream(session.id)` that cannot cope with dropped streams or restarts.